**Q: I'm fairly new to C++, and my Zoom Windows Meeting SDK build dies with "cannot instantiate abstract class". What is it trying to tell me?**

Your listener class omits a pure virtual method, one that the SDK header marks `= 0` and that you must implement. The compiler reports `error C2259`, and the notes beneath it identify the missing method. The Zoom plugin's guide in Anthropic's `knowledge-work-plugins` repository shows this example:

```
error C2259: 'AuthServiceEventListener': cannot instantiate abstract class
note: see declaration of 'AuthServiceEventListener'
note: due to following members:
'void IAuthServiceEvent::onNotificationServiceStatus(SDKNotificationServiceStatus,SDKNotificationServiceError)': 
  is abstract at auth_service_interface.h(256)
```

Three things appear there: the method name (`onNotificationServiceStatus`), its parameter types (`SDKNotificationServiceStatus` and `SDKNotificationServiceError`), and its location, line 256 of `auth_service_interface.h`.